**`Resource belongs to another organization`**

`Resource belongs to another organization` is an error that the Anthropic Terraform provider can stop with after you switch organizations. It isn't the only possible outcome of a switch. The plan might instead propose to create a resource again. Applying such a plan leaves the original resource outside Terraform, which means Terraform no longer manages it. After changing the organization, read the plan for resources that it would create a second time before you apply.